**We already allowlisted everything the Claude Code CLI needs. Shouldn't the Claude Desktop app just work on the same firewall rules?**

Not necessarily. The host list for the standalone Claude Code CLI covers only the command-line tool. The Claude Desktop app, and claude.ai opened in a browser, fetch their application code and user content from Anthropic's content delivery network (CDN) hosts, so they need network access beyond what the CLI requires. Those CDN hosts include `assets-proxy.anthropic.com` and the `*.claudeusercontent.com` origins. Treat the Desktop app and claude.ai as separate items in your allowlist review and add the CDN hosts for them. A firewall that admits `claude.ai` while blocking the CDN hosts can stop both apps from loading.